Two levers on a Claude API cost shortlist sometimes draw their savings from the same tokens, and only one can be credited. Imagine that the higher-ranked lever has a ceiling of 30% of the bill and the next has 20%, with 12 points shared between them. The first keeps 30% and the second is listed at 8%. This adjustment, called deflating for overlap, happens after every ceiling has been sized unconditionally and ranked, and it stops the total from exceeding actual spend.